A student teacher has four things on his list for next week's ratio unit: a new lesson, easier and harder versions of it, some help getting ready to teach it, and a quick way to see what students understood. He wants to know whether one tool in Anthropic's anthropics/k12-teacher-skills repository covers all four.

The `k12-check-for-understanding` skill covers only the last. It builds a short formative math check and a teacher guide, and its description hands the other jobs to sibling skills. Creating a lesson is the work of `k12-lesson-plan-creation`, which brings its own exit ticket. Tiering a lesson, meaning adapting it into versions for different proficiency levels, belongs to `k12-lesson-differentiation`. Preparing a teacher to teach a lesson belongs to `k12-lesson-prep`. The new lesson he requests from the planning skill therefore already comes with an exit ticket.